A hobbyist programmer, Samuel, has a patch for Anthropic's Terraform provider. He wrote it himself, but he knows that another company holds a patent related to part of it. He asks whether he has to mention that.

He does. Section 5, "Original Creation," of the Anthropic Terraform project's Individual Contributor License Agreement (CLA) v2.2 contains two representations. The first is that each contribution is the contributor's original creation; for submissions on behalf of others it points to section 7, on third-party work. The second is that submissions include complete details of any third-party license or other restriction, including but not limited to related patents and trademarks, that is associated with any part of the contributions and of which the contributor is personally aware. Since Samuel knows of the patent, his submission includes its complete details.